**A public site where Claude keeps asking**

Hannah, a purchasing analyst, has Claude compare prices on a supplier's public website in Claude Desktop on third-party (3P). Claude asks her before every one of its actions there, though it works freely on other public sites.

Anthropic's site safety check, which compares public website addresses with a site safety list, can flag a site for confirmation rather than block it. The built-in browser's site policy decides what happens next. Under the default `allow` policy, Claude asks the user before each action on a flagged site. Under `block`, listing the site in `builtinBrowserAllowedDomains` lets Claude work with it without asking each time. Her administrator could use this JSON from a bootstrap server or the Linux managed file:

```json
{
  "builtinBrowserEnabled": true,
  "builtinBrowserDefaultDomainPolicy": "block",
  "builtinBrowserAllowedDomains": ["supplier.example.com"]
}
```

Under `block`, Claude opens only listed sites. A site that the check blocks outright stays blocked even when listed.